"No decision is finalized without human action." Under that rule, a payer professional is shown the AI recommendation, loaded from the earlier intake assessment, and has to confirm, reject, or override it explicitly. An approval yields an authorization number and a pend yields documentation requests; a notification letter for the provider and a complete audit trail are also produced. This stage is Decision & Notification, Subskill 2 of the Prior Authorization Review Skill in Anthropic's Claude for Healthcare plugin.